A trace may show a call still in progress while a model request is also under way. For Claude Managed Agents (beta, `managed-agents-2026-04-01`) with async tools, that picture is valid, so code that analyzes traces shouldn't assume calls and model requests always follow one another in strict sequence. Overlap with model requests is allowed for the OpenTelemetry span of any call that the API runs.